"The second gray button, under the price" is how Wei keeps describing things to Claude, and his checkout screen has four gray buttons. He wants to point instead.

The **Select element** control in Claude Code Desktop's iOS Simulator pane does that. The pane, a public beta on macOS, shows his app on a simulated device, and this control needs Claude Desktop v18.58791.0 or later.

1. He clicks **Select element** in the controls under the device. When the pane is too narrow to show the button, the option is in the **More actions** menu under the device.
2. He clicks the button or label on the device screen, then clicks **Add to chat** in the card that opens.
3. He clicks **Select element** a second time to go back to tapping and swiping.

The element is now part of his message to Claude.